**Sync is reconnected, yet new hires still need invitations**

Last month a manufacturing group turned off the only directory sync in its Claude parent organization. This week the parent admin connected a new one. Chen, who administers the design division's child organization, notices that he still has to invite new hires himself.

His organization switched to invite-only provisioning, where admins add users by invitation, when the last directory (the users and groups synced through SCIM) was removed. Removing the last single sign-on connection causes that switch too. Connecting a directory later doesn't switch provisioning modes back automatically.

A child organization admin must choose the mode again. Chen opens his organization's admin settings and, under **User provisioning**, chooses SCIM directory sync or just-in-time (JIT) provisioning. This applies to multiple identity providers, a beta feature for parent organizations enrolled in centralized management, on Enterprise plans and Claude Platform.